**`X-MCP-Subscription-Id`**

`X-MCP-Subscription-Id` is an MCP-specific HTTP header defined by SEP-3415, the Model Context Protocol Events Extension proposal created on 2026-10-05. It travels on webhook deliveries next to the Standard Webhooks headers and holds the subscription `id`, which the server returns in its `events/subscribe` response. Its job is to let the receiver pick the right signing secret before it parses the body. The `id` is only a routing handle, and knowing it authorizes nothing.

```
X-MCP-Subscription-Id: sub_a3f1c8e2b0d49f7e
```